**Claude Code cloud sessions compared by plan**

Anthropic's general availability announcement for Claude Code cloud sessions settles two separate questions: who can use cloud sessions, and who was offered a one-time credit for them. The answers differ by plan.

| Plan | Access to cloud sessions | One-time credit announced |
|---|---|---|
| Pro | Available | $100 for existing subscribers |
| Max | Available | $250 for existing subscribers |
| Team | Available | Not named in the offer |
| Enterprise | Available to users with premium seats or Chat + Claude Code seats | Not named in the offer |

Enterprise is the only row where access carries a seat condition. Pro, Max, and Team are listed by plan name alone, while an Enterprise user needs one of the two seat types.

The credit is narrower than access. It is addressed to existing Pro and Max subscribers, it is given once, it is for cloud sessions, and it is separate from usage limits. Anthropic notes that terms apply.

For starting a session, Anthropic lists four routes: claude.ai/code, the Code tab in the Claude mobile app, the desktop app, and the command `claude --cloud`. An existing Max subscriber, for example, could start a cloud session from the mobile app's Code tab and was offered $250, while an existing Pro subscriber running `claude --cloud` was offered $100.